A routing workflow sorts requests into categories and gives each category its own prompt. For a video script generator built with the Claude API, one example set of categories has six genres:

- Entertainment: high-energy, culturally relevant content with trendy language
- Educational: clear, engaging explanations with relatable examples
- Comedy: sharp, unexpected content with clever observations and timing
- Personal vlog: authentic, intimate content with conversational storytelling
- Reviews: decisive, experience-based content highlighting strengths and weaknesses
- Storytelling: immersive content using vivid details and emotional connection